After a Friday permissions change at a university press, three copy editors report that Claude features they used the day before are gone. The administrator had moved all staff to the new team-based permissions in one batch while preparing Claude Cowork on Claude Enterprise, and those three weren't in any team that had permissions assigned.

They were migrated to custom roles, which an admin creates and assigns to groups, without having a role. Users in that state lose access to every feature that custom roles control.

Either of two actions restores access: get them a role by placing them in a group that has one, or switch them back to their previous role.

For later batches, the administrator should migrate users only once the roles are configured and every person being migrated belongs to a group with a role.